**I run several projects in the Claude app at once. Memory is one shared pool, so details from my client work will turn up in my launch planning project, won't they?**

No. When you use projects in the Claude app, Claude creates a separate memory for each one. Anthropic's own example at the September 11, 2025 launch of memory matches your case: product launch planning stays separate from client work. It also mentioned confidential discussions remaining apart from general operations. The boundaries are meant to let you and your team handle complex, concurrent initiatives without mixing unrelated details, and Anthropic describes them as "a safety guardrail that keeps sensitive conversations contained."